**Claude Platform, direct. What exactly triggers Access Transparency for a workspace?**

Under Enterprise Frontier Safeguards (EFS) or Enterprise Data Controls (in beta on Claude Platform), any one of three actions on that workspace does it:

- Turning on EFS
- Attaching a customer-managed key
- Turning off Anthropic Human Review, in which a small Anthropic team reviews what automated safety monitoring finds

Access Transparency, the record of Anthropic personnel viewing your data, then turns on for that single workspace. The same three triggers and the same workspace-by-workspace behavior apply on Claude Models on Google Cloud (Anthropic managed), although on that platform using EFS is the only way to turn Anthropic Human Review off.